**The `details` object in a Plugins API error**

`error.details` carries extra fields when one status from the Claude Enterprise Plugins API has several causes that call for different handling. It holds `error_code`, plus `plugin_id` or `plugin_version_id` when the cause involves one. The body otherwise follows the standard Claude API error shape, and `request_id` is the value to quote to support.

```json
{
  "type": "error",
  "error": {
    "type": "invalid_request_error",
    "message": "...",
    "details": {
      "error_code": "plugin_name_taken",
      "plugin_id": "plugin_01Hq3vX8kZcN2mB7pR4tY9wL"
    }
  },
  "request_id": "req_018EeWyXxfu5pfWkrYcMdjWG"
}
```